On Friday, solo developer Jonas asked Claude Code, inside his recipe app's repository, for a mockup of a meal-planner screen. He liked the result and closed his laptop. On Monday he wants to write the feature, and he is about to start fresh and explain everything again.

He doesn't have to. A Claude Design prototype that was designed in Claude Code can be built from the session that made it. On Friday, Jonas could have stayed in that session and asked Claude to build the screen. To come back later, he opens the design from Artifacts, where designs are saved, and uses the button next to Share. That button reopens the session that made the design, and there he asks Claude to build it.